In a video-editing copilot, the available actions depend on which panel is open: color tools disappear and audio tools appear when the editor changes tabs. The developer rebuilds the `tools` array on every Messages API request to match.

Claude Opus 5.6 treats that as an edit. Each time a thinking block is sent back, its prefix check compares `tools` (C# and Go: `Tools`), the `system` prompt, and the earlier messages, and by default a change produces a "bound to a different conversation" 400 error.

A beta feature covers this case. The copilot keeps its original `tools` value and adds or removes tools in a system message placed after the existing history. It must also send the beta header for the platform it runs on. Besides being append-only, this approach keeps prompt cache hits.